# The anatomy of a late result in Claude API async tools

Async tools on the Claude API let an application answer a slow call to a custom tool immediately and supply the output afterward. The immediate answer is a *running result*, a `tool_result` block with `"status": "running"`. Any result sent afterward for the same call is a *late result*. The feature needs a model that supports async tools, a tool loop of your own, and the wait tool (type `wait_20261101`) in `tools`.

A late result has no special block type. It is a `tool_result` block that carries the earlier call's `tool_use_id`, placed in your next `user` message. A final result, which ends the call, needs no `status`. This message answers Claude's `wait` call (`toolu_02`) and delivers the outcome of an earlier test run (`toolu_01`):

```json
{
  "role": "user",
  "content": [
    { "type": "tool_result", "tool_use_id": "toolu_02", "content": "A result arrived." },
    {
      "type": "tool_result",
      "tool_use_id": "toolu_01",
      "content": "227 passed, 1 failed: test_login"
    }
  ]
}
```

The two blocks could be swapped, since `tool_result` blocks may appear in any order relative to one another. They must all precede any text in the message, as in every `user` message.

For `content`, running results and late results obey the rules of any `tool_result` block, with one exception: `tool_reference` blocks aren't allowed in them. A tool that returns such blocks should finish first and send them in a single final result that is also the call's first result.

Claude's previous response determines what accompanies the late result. If that response made tool calls, as it did above, the late result joins the message that answers them. If it ended the turn, the late result can form the entire message, unless that response was empty. Separate rules cover a response with a server tool call or MCP connector call that still lacks a result.